An API key exported in the shell normally beats a configuration profile when the Anthropic SDK resolves credentials. The latest version of the `ant` CLI offers a way to use a profile regardless of such variables. Its API requests can disregard `ANTHROPIC_BASE_URL`, `ANTHROPIC_AUTH_TOKEN` and `ANTHROPIC_API_KEY` even while they remain set. This exception to the standard precedence applies when the profile is named on the command line with the `--profile` flag.